Claude Code's model pickers on claude.ai and in the Desktop app reflect the organization's `availableModels` allowlist, the setting administrators use to restrict which models users can select. Models that the list excludes are hidden or greyed out. This display is a convenience for users and nothing more: the state of the picker doesn't enforce the allowlist. Enforcement happens on each Claude Code surface according to the allowlist that the surface receives.